**Q: We'd love to turn real production conversations with Claude into an eval set. Can OpenTelemetry traces give us that, or do we need separate logging?**

Traces can do it if you use the Full content mode, which is `content` in the Anthropic SDK. It gives the most visibility in Claude API OpenTelemetry tracing. Spans include model prompts and responses plus everything that the default Metadata only mode records, such as identifiers, timing, status, and token counts. With that data you can build evals from real traces, read full conversations, and see why a run failed or was slow.

Review one thing first. Your observability platform stores the exported content under its own access and retention settings, so confirm that those settings meet your organization's requirements.